"If it signs in for me, doesn't it have to read my password?" Gerald, a retired bus mechanic, put that question to his daughter when she suggested letting an AI assistant handle some of his online errands. He assumed that anything able to log in must be shown the password first.

According to the Claude marketplace listing for the 1Password connector, Claude Duet is not shown it. The listing says, "1Password fills your login directly into the page, so Claude Duet can't see your password." The filling is done by 1Password, the password manager where the login is stored. Claude Duet asks for a login, Gerald approves the request in 1Password, and 1Password enters the details on the site's page. Claude Duet can then carry on with the task he handed off.